Two remedies, tried in order, address Claude Code requests rejected with a 400 status over their effort level. Start by moving to Claude Code v2.1.314 or a newer release, followed by a restart. Should requests keep failing after that, delete any `output_config.effort` key that is set inside `CLAUDE_CODE_EXTRA_BODY`. The exact text of the failure that these steps resolve is `API Error: 400 Invalid effort level`.